# Four places a secret can end up in a Terraform workflow for Claude Platform

Running the Anthropic Terraform provider (`anthropics/anthropic`) leaves files behind, and each kind needs its own handling.

## State

State is Terraform's record of the resources it manages. It belongs in a remote backend that encrypts it, keeps versions, logs and controls access, and supports locking. Read access goes only to the pipeline that applies it. S3 with a KMS key and least-privilege IAM is one such setup, GCS with a customer-managed key is another, and HCP Terraform is a third. A `.tfstate` file is never committed to version control.

## Saved plans

A plan written to a file is handled as a secret. The value of each variable is recorded in it unless that variable is ephemeral. This matters for the provider's write-only arguments, whose names end in `_wo` and which carry values such as vault credential secrets. Any variable that feeds one of them is declared like this:

```hcl
variable "credential_secret" {
  type      = string
  ephemeral = true
}
```

Leaving out `ephemeral = true` would put the secret into the saved plan.

## CI artifacts

State or plan files that a CI system keeps between jobs are also secrets, and they get the same protection as any other credential.

## Debug logs

When the provider logs API requests and responses, it masks two things: the credentials it authenticates with, and fields flagged as sensitive in the schema. A secret that lands anywhere else, for instance in an unflagged field or the text of an error message, can still be present. A log is therefore reviewed before anyone else receives it.

HashiCorp's [Manage sensitive data](https://developer.hashicorp.com/terraform/language/manage-sensitive-data) guide covers further practices.